Firm associates finish setup by confirming that the pivot fact, on which their case turns, was captured correctly, and by giving the next deadline so work can begin there. In-house counsel and solo practitioners finish another way, with an invitation to try intake on their most live matter:

```
/litigation-legal:matter-intake
```

In-house users are also told that each matter intake reads from their practice profile. These role-specific closings are scripted in the litigation-legal plugin's `cold-start-interview` skill in anthropics/claude-for-legal.